`async with` opens a `.with_streaming_response` call on `AsyncAnthropic`, the async client of the Anthropic Python SDK. That property lets your code stream the HTTP response body itself. Inside the block, the piecewise readers `.iter_bytes()`, `.iter_text()`, and `.iter_lines()` go in an `async for` loop. The remaining readers, `.read()`, `.text()`, `.json()`, and `.parse()`, are awaited.

```python
async def main() -> None:
    async with client.messages.with_streaming_response.create(
        max_tokens=1024,
        messages=[{"role": "user", "content": "Hello, Claude"}],
        model="claude-opus-5-6",
    ) as response:
        async for line in response.iter_lines():
            print(line)
```